**Two laptops, two different first screens**

A school district's endpoint administrator set up Claude on two teachers' laptops. One opens to the ordinary claude.ai sign-in page. The other opens to an error about its settings. He assumed both had the same fault.

They don't, and Claude Desktop on third-party (3P) signals the difference through the screen it shows. On a device that has a profile or a local configuration, the standard claude.ai sign-in screen in place of the home screen means the configuration was not read. He should look for causes such as a missing or misspelled `inferenceProvider` key, or a configuration applied while the app was running.

A configuration error means the app did read the configuration but can't use it, for example because a required key for the chosen provider is missing or invalid. For that laptop he checks **Help → Troubleshooting** or the application log.